A backend developer scans the list of tools that come with the Atlassian connector for Claude and finds names for Jira, Confluence and Loom but none for Bitbucket, where his code lives. He wonders whether his repositories are out of reach.

They are not left out. Atlassian's Rovo MCP Server, which is the connector, presents its tools in two groups. Claude sees a core set directly: tools for Jira, Confluence, Loom, Rovo Search and Teamwork Graph. Further tools are discovered on demand, and that group covers Bitbucket, Goals, Projects, Teams, Focus and Talent. Bitbucket belongs to the second group, which explains why no Bitbucket tool appears by name in the listed set. Among the listed tools is a general one named discover. Whatever Claude reaches in either group runs with the developer's existing Atlassian permissions.